**Q: I've had Claude Max for a while and know the price, but this invoice shows a different number. What usually causes that?**

Two causes are the most common on Claude Pro, Max, and Ultra plans purchased on the web. The first is a plan change in the middle of a billing cycle, which is charged at a prorated amount. An upgrade, for instance, bills one full cycle of the new plan less the value left in the old one. The second is a credit or applied balance, meaning credit on your account that lowered the amount due. Each appears as its own line on the invoice, so read the line items to see which one applies.